Deephive is Deepgram's in-house multi-agent support system, built with Claude Code by an engineer named Jake. A central Opus-class agent reads a problem and spawns parallel, read-only Sonnet-class workers. They pull context from Slack, DevRev, Notion, GitHub and Asana, then synthesize a diagnosis and draft internal handoffs and customer replies. Anything sent or changed needs human approval. Deepgram supports its top accounts this way, Anthropic among them, moving from root cause to pull request in hours and to GPU-spec recommendations in minutes.